What happens after cosign reports all three artifacts of a Claude Enterprise MCP tunnel release as verified? The digests that just passed become the references used for deployment, for the chart as well as for both images. An organization that would rather pull from a registry of its own takes one more action at this point, which is copying the verified release into its private registry.